On Claude's Team and Enterprise plans, an owner of the organization controls whether a Claude Design prototype can be shared with people outside that organization. That setting is the thing to consider when a recipient can't open a shared link. The fallback is Export, which produces a file, such as a PDF or an HTML page, that you send to the person in place of the link.